Waiting on other people is where a renewals specialist keeps losing track: a customer hasn't answered, an internal ticket is open, and nobody remembers to look again. In the setup that Shahboz Ibragimov of Anthropic's Japan team described on October 16, 2026, Claude Tag (Claude as a member of the Slack workspace) handles that. When a customer or another team needs to reply first, Claude sets a reminder for itself to check back on a set day. In his example, it set one for Tuesday to see whether the customer had replied and whether the deal desk had answered the ticket. When the reminder comes due, Claude checks both and posts where things stand in the same thread. If someone needs a nudge, Claude drafts the message and tags Ibragimov to send it.